Five jobs have a dedicated skill in Baton, the persistent-memory plugin for Claude Code. Confirming that the hooks run on a machine belongs to `baton-doctor`, and sorting past work into task folders belongs to `baton-inventory`. Setting up an OpenRouter key is handled by `baton-key`. Beginning a big task with several directions calls for `baton-plan`, while defining a task before acting on it is the role of `baton-task`.